A novelist is deep in a chapter discussion when Claude shows a message saying that he has reached a usage limit. He knows that his account has a free refill and braces himself to dig through the menus to find it.

He can skip the search. The refill is a limit reset, which Claude gives occasionally to eligible plans, and its "Reset for free" button appears in two places. One is the Limit resets section of Settings > Usage on the web, Claude Desktop or Claude Mobile. The other is the limit message itself, which carries the same button. The exception is Claude Code in a terminal or IDE, where the button isn't currently available. Wherever he clicks it, using the reset is final and can't be undone.